Context editing is a Claude API pattern for long-running agents whose context grows stale over many turns. It clears tool results and thinking blocks according to configurable thresholds. Typical stale material includes old tool results and thinking that has already been completed. No summary is written in the process: context editing keeps the transcript lean by removing content, which distinguishes it from compaction, the pattern that summarizes.